**Q: Honestly, I have no idea how to put a number on how much my project will matter. Does that mean impact assessment is pointless for me?**

It doesn't. Phase 5, "Comparative Assessment," of the Optimization Function Selection reference in the scientific-problem-selection skill (Anthropic's bio-research plugin) holds that comparing projects is valuable even when absolute impact is hard to estimate. The exercise sets your project beside two alternatives, taken from the literature or hypothetical. All three go in a table with a row each, labeled Yours, Alt 1 and Alt 2. The columns record the evaluation framework, an X-axis score, a Y-axis score and an overall assessment. The two axis scores correspond to the framework's two measures of impact, and each is rated Low, Medium or High with reasoning attached.